# Worked Example: Strengthening Eval Queries for a CSV Analysis Skill

An author has written an Agent Skills skill for CSV analysis and wants to test whether its `description` makes an agent load the skill at the right times. The test prompts, called eval queries, sit in `eval_queries.json` as an array of objects that pair a `query` string with a `should_trigger` boolean.

**First draft**

```json
[
  { "query": "analyze this CSV", "should_trigger": true },
  { "query": "Write a fibonacci function", "should_trigger": false },
  { "query": "What's the weather today?", "should_trigger": false }
]
```

This draft teaches the author little. The positive query asks for exactly what the skill does, so any reasonable description would trigger on it. The Fibonacci prompt is obviously irrelevant and tests nothing. The weather prompt shares no keywords with the skill and is too easy.

**Additions for the second draft**

```json
[
  { "query": "my boss wants a chart from this data file", "should_trigger": true },
  { "query": "I need to update the formulas in my Excel budget spreadsheet", "should_trigger": false },
  { "query": "can you write a python script that reads a csv and uploads each row to our postgres database", "should_trigger": false }
]
```

The new positive case is the most useful kind: the skill would help, yet the link is not obvious from the words alone, so the description's wording decides the result.

Both new negatives are near-misses, meaning they overlap with the skill in keywords or concepts but call for different work. The budget request touches on spreadsheets and data, but it needs Excel editing. The script request mentions CSV, but its task is database ETL (extract, transform, load). Near-misses are the most valuable negatives because they show whether the description is precise rather than just broad.